# Minting and exchanging: two token events from the Claude Code agent proxy

The Claude Code agent proxy injects credentials into requests that Claude Code sessions send to approved external services. For an `anthropic_oidc` credential, the Compliance API activity feed (`GET /v1/compliance/activities`) describes the proxy's token work with two activity types.

The first is `ccr_agent_proxy_anthropic_oidc_token_minted`, which records that the proxy minted a short-lived identity token. Its `target` field holds the credential's configured target, such as "aws", "gcp" or "direct", and `token_expires_at` gives the moment the token expires. The `audience` field depends on the target:

| Target | Value of `audience` |
|---|---|
| "aws" | The fixed token-exchange audience |
| "gcp" | The credential row's Google workload identity pool provider URL |
| "direct" | The audience configured on the credential row |

The second is `ccr_agent_proxy_anthropic_oidc_token_exchanged`. It records that the proxy traded a minted identity token for short-lived credentials in the organization's own cloud. Only exchange targets, such as "aws" and "gcp", produce it. The "direct" target has no exchange step, so it never yields an exchanged event.

Both steps are cached, and neither activity type is a request log. A minted event corresponds to a fresh token issuance; when the proxy answers a request from its short-lived token cache, no token is minted and nothing is recorded under that type. An exchanged event corresponds to one exchange call; when the proxy reuses an entry in its exchanged-credential cache, no second exchange happens and no event appears. Detail about individual requests that carried the injected credentials is found in the agent proxy network events.